Phrases like "a lot of" and "pretty good" are too casual for an investment banking deck. Contractions and exclamation points also break the expected register, as do vague quantifiers that carry no number and shifting terms for a single concept. Patterns for replacing such wording are in `references/ib-terminology.md`, a reference file that Claude is pointed to during the language polish step of ib-check-deck, the presentation checker in Anthropic's anthropics/financial-services repository.